**Cursory and detailed feedback compared in Warp's agent loop**

Warp, an AI-powered terminal built on the Claude Platform, traced its agent quality problems to one cause: feedback to an agent of any purpose typically vanishes at the end of the session, taking critical context out of the agentic loop. Warp's answer was a framework based on Agent Skills (files that encode knowledge for an agent) in which feedback compounds over time. The kind of feedback affects what the loop can learn.

| | Cursory feedback | Detailed feedback |
|---|---|---|
| Typical form | A binary thumbs up/down | Domain-specific comments from a senior engineer |
| States the reason | No | Yes |
| Value, in the Warp team's view | Lots of it can be worth less than a little detail | A small amount can be worth more than lots of cursory feedback |

The team ranks quality above volume while holding that volume still helps. Founder Zach Lloyd says good signal can come from a relatively small sample if the feedback is very detailed, then adds: "That said, the bigger the corpus of quality signal, the better."

Warp's issue triage demonstration shows the detailed kind. On a sample issue, the triage agent's inner skill missed the "ready to spec" label, which tells a contributor that work on product and technical specs can begin. A maintainer replied on the issue itself with both his expectation and his reason for it, so the agent could act on the comment later.

The location of that comment matches another Warp recommendation: capture feedback automatically on the pull request or issue where people already work, with no extra submission step. Lloyd's reasoning is that "low friction is what keeps signal flowing," and that a skill cannot be improved without feedback.